The `model` and `color` fields are both required strings in a plugin agent's YAML frontmatter, per the create-cowork-plugin component schemas in Anthropic's anthropics/knowledge-work-plugins repository. `model` takes one of four values: `inherit`, `sonnet`, `opus` or `haiku`. `color` takes one of six: `blue`, `cyan`, `green`, `yellow`, `magenta` or `red`. The sample `code-reviewer` agent uses:

```markdown
model: inherit
color: blue
```